**Cancelling a Claude Pro, Max, or Ultra subscription: where it happens**

A Claude Pro, Max, or Ultra subscription can be cancelled at any time, and the cancellation is done from the platform where the person signed up. Each platform has its own instructions: one set covers the web version of Claude (claude.ai) and Claude Desktop, another covers Claude for iOS, and a third covers Claude for Android. To avoid a charge for the next billing period, the subscriber should cancel at least 24 hours before the next billing date.